**Briefing: Compliance and Concomitant Therapy in the NIH-FDA Protocol Template**

Two adjacent sections of the NIH-FDA template for Phase 2 and 3 IND/IDE trials, which the clinical-trial-protocol skill in Anthropic's anthropics/healthcare repository carries as an asset, deal with what participants take or use during a study.

*Section 6.4, Study Intervention Compliance.* The protocol defines how adherence, such as administration of the intervention or use of a device, will be assessed and, if applicable, verified. Plasma assays, electronic monitoring devices and daily diaries are the verification methods given as examples. The section also discusses which documents are mandatory to complete, a participant drug log being one example, and which source documents or records feed the compliance calculation.

*Section 6.5, Concomitant Therapy.* Content is entered only if applicable; otherwise the section is noted as not applicable. It should agree with the medication restrictions in the inclusion/exclusion criteria. Writers describe the data recorded on permitted concomitant medications, supplements, complementary and alternative therapies, treatments and procedures, and say when collection happens, for instance at screening or at all study visits. They also address how allowed therapy might affect the outcome, through drug-drug interaction or direct effects on study endpoints, and how the independent effects of concomitant and study interventions could be ascertained.

*Example wording.* Section 6.5 supplies text to customize as needed: "For this protocol, a prescription medication is defined as a medication that can be prescribed only by a properly authorized/licensed clinician. Medications to be reported in the Case Report Form (CRF) are concomitant prescription medications, over-the-counter medications and supplements." Section 6.4 has no example text, only instructions and an `<Insert text>` placeholder.